Two counts at a moving company refuse to agree. A dashboard tallies the staff's Claude chats by adding creation events and subtracting deletion events, yet fetching the oldest chats fails for dozens that the tally still counts as live.

The gap can come from the organization's retention policy. When that policy deletes a chat, the Claude Compliance API answers a read with 404 `not_found_error`:

```text
Chat conversation not found: 'claude_chat_01H5CWunD7RpVJ5bHa8RCkja'
```

The Activity Feed (`GET /v1/compliance/activities`), however, records no `claude_chat_deleted` activity for that removal. Any reconciliation built on delete activities alone misses those chats, so the dashboard should also consider the result of reading the chat. This 404 has other causes too: a hard delete through an earlier Compliance API call, or a chat in an organization the key cannot read.